**When the analyzing-financial-statements skill finishes, I get an Excel report and not just bare numbers, correct?**

Correct. An Excel report with formatted results is one of five things that the analyzing-financial-statements skill in Anthropic's claude-cookbooks repository lists in its output. The other four are the calculated ratios with their values, industry benchmark comparisons, trend analysis, and interpretation and insights. Two of these depend on a condition. Benchmark comparisons are included when they are available, and trend analysis is included if you provide multiple periods of data, so statements for a single period don't meet that condition.